Setup work that should run once per streamed Claude reply, such as creating an empty chat bubble, belongs on a different event than work that repeats, such as adding words to that bubble. In a Claude Messages API stream read with the TypeScript SDK, the one-time opening event with the message metadata is `message_start`, and the one-time closing event that marks the message complete is `message_stop`. The event that recurs for every token or chunk of content is `content_block_delta`.